**The beta tool runner's built-in threading fallback**

The beta tool runner's message thread always comes with `continue_unthreaded`. The runner uses such a thread (beta server-side conversation storage on the Messages API) by default in SDK releases that ship the thread helper, on platforms that support threads. If a turn returns `thread_unsupported_request`, the runner re-sends that same turn without the `thread` field and omits the field on every turn after it. A standalone SDK thread helper differs: on default settings it hands this error to application code.